**What tools does the GetSearchablePDF connector expose? Exact names, please.**

GetSearchablePDF, the Claude marketplace connector that adds a text layer to scanned PDFs and to PNG and JPEG images, provides five tools:

- `searchable_pdf_convert`
- `searchable_pdf_pages_left`
- `searchable_pdf_prepare_upload`
- `searchable_pdf_redo_with_ocr`
- `searchable_pdf_status`

All five names begin with the prefix `searchable_pdf_`. The listing describes ordinary use in conversational terms: a user attaches a PDF, asks Claude to make it searchable, and follows progress in a panel that later shows a Download button for each file.